Aisha maintains a virtual classroom app for Zoom. Out of habit from other projects she gave her overlays stacking numbers in the thousands, and old pictures and departed students' tiles are never removed. During a review she asks what the recommended practice is.

The Zoom plugin in anthropics/knowledge-work-plugins addresses both points in its performance tips for Layers API immersive mode, the view in which an app lays out the meeting video itself. It recommends keeping `zIndex`, the stacking order where higher values sit on top, low: in the 0-10 range. Its own examples use 0 for a background, 1 for participants and 2 for a webview. It also recommends clearing unused elements to free resources:

```javascript
await zoomSdk.clearParticipant({ participantUUID: 'uuid' });
await zoomSdk.clearImage({ imageId: 'id-from-drawImage-response' });
await zoomSdk.clearWebView();
```

To clear an image later, Aisha has to save the `imageId` that `drawImage` returns.